From as few as 14 tokens to as many as 6,427: that was the spread in how much Claude Opus 5.5 thought about a single prompt over three runs. By setting, `max` used 2,958–6,427, `xhigh` 234–275, `high` 19–116, `medium` 77–97 and `low` 14–16. These are the thinking token counts from Anthropic's example sweep of the Claude API's effort levels, and a different model or prompt will produce different ones.